**Q: Any workaround for Claude Code's `Illegal instruction` crash? If not, where do I follow it, and what goes in a report?**

There's no native-binary workaround. The error means the Claude Code binary uses CPU instructions that your processor doesn't support, and other install methods fetch that same binary. Status is tracked in issue #50384 of the anthropics/claude-code repository: https://github.com/anthropics/claude-code/issues/50384.

When you report it, include your CPU model. On Linux, get it with:

```bash
grep -m1 "model name" /proc/cpuinfo
```

On macOS, run this instead:

```bash
sysctl -n machdep.cpu.brand_string
```